**Q: What gets saved so that later turns can skip ahead to the fallback model, and are there setups where nothing is saved?**

That shortcut is called sticky routing, part of server-side fallback on the Claude API (beta, `server-side-fallback-2026-07-01`): after a fallback model answers a refused request, later requests for the conversation that set `fallbacks` go straight to it. The API stores two things to do this, a hash of the conversation's start and the model's ID. The content itself isn't stored.

Under zero data retention (ZDR), or with customer-managed encryption keys, nothing is recorded. Requests in those setups have no sticky routing, so later turns aren't sent directly to the fallback model.